**Balancing budget, latency, and ability**

A startup building a support assistant wants quick replies and a low bill, yet it also needs a model capable enough for hard questions. Claude Haiku 5.5 is the fastest in the current lineup, while Claude Opus 5.6 is the model to start with for most workloads. Trading off cost, speed, and capabilities like this is the subject of a Claude Platform guide titled "Choosing the right model," available at https://platform.claude.com/docs/en/about-claude/models/choosing-a-model.